Marcus, a paralegal, hears that his firm's copy of Claude Desktop is moving to a layout with one tab for both short questions and longer jobs. He has months of earlier conversations that he still refers to, and he starts copying them into a document in case they vanish.

He doesn't need that backup because of the change itself. The layout is Unified Claude, which brings quick chats and longer agentic tasks into a single **Claude** tab in Claude Desktop on third-party platforms (3P). With Unified Claude on, users keep both their earlier chats and their earlier tasks. The sidebar lists the two kinds together, so Marcus looks in one list for last month's quick question and for the longer task he ran the week after.